**How to restrict file reads and protect credentials in Claude Code**

These steps follow Anthropic's "The enterprise guide to securing coding agents" (November 23, 2026). They cover local sessions, which run on a developer's machine, and cloud sessions, which give each task its own VM.

**For local sessions**

1. Add Read deny rules for sensitive paths under `permissions.deny`. This is the baseline, a starting point that developers can add to.
2. For a lock that developers can't change, confine file-tool reads to the project and block specific listed paths. The settings are `permissions.blockReadsOutsideWorkingDirectories` and `sandbox.filesystem.denyRead`.
3. Block credential files with Read deny rules.
4. Set credential masking with `sandbox.credentials`. Masking lets a command sign in without ever holding the real value.

**For cloud sessions**

1. Use the same Read deny rules as the baseline.
2. Limit the Claude GitHub App to approved repositories. This determines which repositories sessions can clone and push to.
3. Have organization Owners store keys as Network secrets on shared environments, the environments whose settings members can't change. The guide says never to store keys as environment variables.

**A limit to plan around**

Reads can be locked for local sessions, but cloud sessions have no full lock on what they can read. Restricting the Claude GitHub App leaves one route open: developers can still upload a local repository from the terminal.